**Q: We're planning a couple of interim looks, and I'm curious how Anthropic's clinical-trial-protocol skill lays out the plan. Also, what happens to our results if we stop early?**

The skill (anthropics/healthcare repository) uses a template table with one row per look. Its columns give the timing, information fraction, efficacy boundary, futility boundary and alpha spent, meaning the share of the significance level used at that look. The template's rows are Interim 1 at 50%, Interim 2 at 75% and Final at 100%.

Because the data are examined more than once, confidence intervals and p-values are adjusted for multiple looks. Estimates are adjusted for early stopping bias if applicable. When a trial does stop early, the protocol calls for reporting the reason, the results and the analyses conducted.